The three kinds of memory store failure on a self-hosted worker in Claude Managed Agents (beta) each have their own reporting path. A **mount failure**, where the worker cannot mount a store as it claims a session, is written to the worker's log, and the worker fails the work item. A **sync failure** is written to the worker's log as well, and the session is never told about it. A **refused write to a read-only store** is returned to the agent as a tool error.